Sorting files by resource kind is how you organize a repository of Claude API definitions. Scheduled runs go in `deployments/`, memory stores in `memory_stores/`, environments in `environments/`, agents in `agents/`, and vaults in `vaults/` (`ant` CLI 1.34.0 or later). Skills conventionally live under `skills/`. To send just one definition to the API, name its file, such as `agents/summarizer.md`. To send everything and get one `claude-lock.json` entry per file, pass a dot to `ant apply` (CLI 1.30.0 or later):

```bash
ant apply .
```